**File viewing in Code tab cloud sessions**

File viewing came to cloud sessions in the Code tab of Claude Desktop with v2.2553.0 (2026-09-17). The addition covered three things. File links in the transcript open in the app, the Files pane can search the session's files, and the Background tasks panel shows the output of background commands. The release bundled Claude Code 2.1.274.